An organization that wants one team to control how the Claude app gets onto its Macs, and how those copies stay current, can do so if it is on a Team or Enterprise plan. On those plans, administrators are able to push the app out automatically and keep installs and updates under central management. The product they deploy this way is Claude Desktop for macOS.